**How is an MCP toolset written in Terraform?**

*I have the JSON version with `"type": "mcp_toolset"`. What does it look like in HCL?*

With the Terraform provider, a Claude Managed Agents (beta) agent is an `anthropic_beta_agent` resource, and the Model Context Protocol (MCP) toolset goes in its `tools` argument. The shape is a nested object keyed by `mcp_toolset`:

```hcl
tools = [
  {
    mcp_toolset = {
      mcp_server_name = "github"
      default_config  = { enabled = false }
      configs = [
        { name = "get_issue", enabled = true },
      ]
    }
  },
]
```

This version switches the `github` server's tools off by default and enables only `get_issue`. To disable individual tools while keeping the rest, drop `default_config` and use `enabled = false` on those entries.